Anthropic's Go SDK repository is where to confirm a Claude Managed Agents binding for Go, and the relevant documentation page serves the same purpose. The rule covers any class, method, namespace, field or behavior that a developer has not yet seen in Go form: look it up instead of guessing. Neither a cURL request shape nor the SDK of another language is a valid basis for deducing what the Go binding looks like.